**Q: Consent record-keeping and required assurances in the NIH/FDA template's sample text?**

Both appear in the customizable example text of Section 10.1.1.2 of the NIH/FDA clinical protocol template in Anthropic's anthropics/healthcare clinical-trial-protocol skill. The informed consent process is conducted and documented in the source document, including the date, and the form is signed before the participant undergoes any study-specific procedures. Participants receive a copy of the informed consent document for their records. They must be informed that participation is voluntary and that they may withdraw at any time, without prejudice. The example also has study staff emphasize that declining to participate will not adversely affect the quality of their medical care.